**`memoryStores.update` covers writes to individual memories**

On Claude Models on Google Cloud (Anthropic managed), the IAM permission `memoryStores.update` authorizes updating a memory store and creating, changing or deleting a single memory in it. The roles `roles/claude.admin` and `roles/claude.user` include it. These routes check it:

```
POST /v1/memory_stores/{memory_store_id}
POST /v1/memory_stores/{memory_store_id}/memories
POST /v1/memory_stores/{memory_store_id}/memories/{memory_id}
DELETE /v1/memory_stores/{memory_store_id}/memories/{memory_id}
```

The last route uses the DELETE method yet still falls under `update`. The separate `memoryStores.delete` permission applies only to removing an entire store.